Marco, a logistics analyst, gave Claude a long job crunching shipment files, left for a meeting, and wondered afterward where the code had run and what happens to that workspace while he is away.

His company uses Chat and Cowork unified, the Enterprise plan setting for the new unified Claude experience. There, longer tasks run in an isolated cloud environment. Each conversation that needs one gets its own virtual machine, managed by Anthropic, so Marco's shipment conversation has a machine of its own.

Two time limits apply. After a few minutes idle, the virtual machine is stopped and its disk is saved as an encrypted snapshot. The sandbox environment itself expires 30 days after it was created, counted from creation and not from last use. Marco should therefore not treat the sandbox as permanent storage.